**Which background work does an interrupt actually terminate in Claude Managed Agents? We use both workflow runs and async tools.**

The two behave differently when you send `user.interrupt` to a Claude Managed Agents (beta) session.

Open workflow runs survive: the interrupt ends none of them. One that's running can also keep the session's status at `running`, so the usual `session.status_idle` event might not arrive.

Async tools are affected. In a session that has them, the agent calls its tools from scripts that it writes. The interrupt ends the unfinished scripts on the threads that it reaches, and it closes the tool calls belonging to those scripts. For your setup, expect those scripts and their calls to be gone after the interrupt, while every open workflow run is still open.